# Interview Guide: Server-Side Tool Features in the Claude API

These prompts test whether a candidate can match a Claude API feature to a need. Each has the points of a strong answer.

**"Your product has a very large tool catalog, and a typical request touches three tools. What do you use?"**

Listen for the tool search tool. It is server-side, and it lets Claude discover tools dynamically so the application avoids loading every definition into the context window.

**"Does revealing tools partway through ruin prompt caching?"**

A good candidate names two features that avoid this. Tool search appends discovered schemas to the request instead of swapping them in. Mid-conversation tool changes add or remove tools between turns while the cached prefix survives. That second feature is in beta, needs the header `inline-tools-2026-09-15` or `mid-conversation-tool-changes-2026-07-01` (only the latter on Bedrock Mantle and Vertex), and excludes Claude Sonnet 5. Extra credit goes to explaining who decides: Claude finds tools in tool search, and the application states the change in the beta feature.

**"Describe what happens during programmatic tool calling."**

The expected account runs in order. Claude composes several tool calls into one script, which executes in the code execution container. Whenever the script invokes a tool, the container pauses and the call executes. The script then works on the result with ordinary control flow.

**"What single property separates that from standard tool use?"**

The answer is the destination of tool results. Standard tool use puts each result into Claude's context. Programmatic tool calling returns each result to the running code, and Claude sees only the script's final output.

**Weak signal.** Be wary of a candidate who treats tool search and programmatic tool calling as interchangeable. The first limits tool definitions in context, and the second limits tool results.